Mei Ling lets an agent call her team's API using a key that the agent never holds, and she wants to know what reaches the API if the agent adds its own token or stray connection headers. Her setup uses srt-proxy, the standalone proxy of Anthropic's Sandbox Runtime, where a separate decider process approves requests and can supply a credential through `cred` and `credential` in its allow verdict. When the decider places a credential, the proxy first removes the client's own credential headers: `authorization`, `proxy-authorization`, `cookie` and `x-api-key`, in any spelling. The proxy also keeps upstream requests clean. Hop-by-hop headers, which concern only a single connection, never reach the upstream in any spelling, and request trailers never reach it either.